**Tab order in the report-builder workbook**

The XLSX workbook produced by the report-builder skill, in Anthropic's small-business plugin, has a fixed tab order:

1. **Summary**, with the same metrics as the chat summary in a clean table with comparisons.
2. **One tab per metric group**, such as sales by location, AR (accounts receivable) aging and labor detail.
3. **Raw data**, in last position.

The skill's output template explains that the order matters because owners open the first tab and often stop there.